`## Regulatory footprint` is the heading in the practice file `~/.claude/plugins/config/claude-for-legal/privacy-legal/CLAUDE.md` that lists the regimes checked by the use-case-triage skill in Anthropic's claude-for-legal privacy-legal plugin. For each regime, Claude is told to research the currently operative mandatory privacy/data-protection assessment triggers, cite the controlling statute, regulation or regulator guidance with pinpoint references, and note effective dates. The skill warns against a static checklist, since national and state regulators update trigger lists regularly, and directs Claude to flag uncertainty for attorney verification rather than guess.